**Could our own internal Claude spending take down customers who pay for themselves?**

*We run heavy in-house jobs in the same organization as our app, and a teammate says the two are isolated.*

They aren't fully isolated, so yes. Under Linked billing, the Claude Platform OAuth beta that charges requests to a customer's Claude organization, usage that you bill to customers isn't counted toward your usage tier's monthly spend cap. The cap still applies to those requests, though.

If the usage that you pay for brings your organization to that cap, the Claude API refuses every request from your organization with `enforced_spend_limit_reached`, including the ones a customer would have paid for.